Monday's run spends nearly $20, and Tuesday's run still begins with a full $20 allowance. Scheduled deployments in Claude Managed Agents (beta) behave this way under a cap of `"2000"`, an amount in cents: each session started by the schedule receives its own copy of the limit, with no cumulative ceiling over all runs. A session whose list cost reaches the limit pauses with `budget_reached`. The optional object that sets this per-run cap is `budget` (`Budget` in C# and Go).